The tres-rollup-rules skill of the TRES Finance plugin for Claude Code has a default name format for rollup rules, used when the organization shows no clear naming pattern:

```
<wallet name> - <asset symbol> - <direction> <fees label> (<interval>)
```

The fees label comes from the rule's setting: `fees: ONLY` becomes `fees`, `fees: INCLUDE` becomes `include fees`, and `fees: EXCLUDE` becomes `exclude fees`. The skill's example is `EVM Exec Wallet 1 - ETH - outflow fees (monthly)`. If a single discriminating filter, such as a known method, defines the rule, it is folded into the name.